Instead of relying on manual exports and periodic reviews, compliance teams at Enterprise organizations can read Claude usage data and customer content programmatically and in real time. The stated aims of this access are better observability, auditing and governance. It comes through the Compliance API, which Anthropic introduced on August 20, 2025.